`client.Beta.Organization.Invites.List` is the beta method in the Anthropic Go SDK that lists organization invites. It takes a query of type `anthropic.BetaOrganizationInviteListParams`, calls GET /v1/organizations/invites and returns `*pagination.Page[anthropic.BetaOrganizationInvite]`. Its page type differs from that of several neighboring beta services under `client.Beta.Organization`: the `List` methods of `ServiceAccounts`, `ServiceAccounts.Workspaces` and `ExternalStorage` return `*pagination.PageCursor` instead of `*pagination.Page`.

```go
client.Beta.Organization.Invites.List(ctx context.Context, query anthropic.BetaOrganizationInviteListParams) (*pagination.Page[anthropic.BetaOrganizationInvite], error)
```